It is still dark outside, and an analyst covering energy stocks has to speak at her desk's 7am meeting. News came in overnight on several of her companies. Colleagues will give her only a few minutes and expect a clear view they can act on.

The morning-note skill, one of six skills in the Earnings Reviewer plugin in the Claude marketplace, drafts this type of briefing. The plugin's listing describes concise morning meeting notes that summarize overnight developments, trade ideas and key events for coverage stocks, meaning the stocks an analyst follows. The skill is designed for the 7am morning meeting format, which the listing characterizes as "tight, opinionated, actionable." The analyst would use morning-note to get a short draft on her energy names in that style.